To remove a voicemail, a call recording, a user's call log or a user's call history in Zoom Phone, an app calls one of Zoom's deletion APIs. Three related APIs update a field instead: "Update Voicemail Read Status", "Update Recording Status" and "Update Auto Delete Field". The classic scopes reference in the oauth skill of the Zoom plugin for Claude (anthropics/knowledge-work-plugins) ties all seven of these APIs to the classic OAuth scope `phone:write`.